### Finding the "drop thinking blocks" option in Java

*Java dev. There's supposedly a Claude API switch that discards thinking blocks that no longer match the history after compaction. What's it called, and where does it go?*

In Java it's `prefixMismatchBehavior`, and PHP spells it the same way. C# and Go use `PrefixMismatchBehavior`, and the base name is `prefix_mismatch_behavior`. It belongs in your thinking block binding settings, with the value `"drop_block"`. The request must also carry the `thinking-binding-controls-2026-08-01` beta header. It's useful when you keep recent turns after a threshold compaction summary, since their thinking blocks fail the prefix check on models with preserved thinking. On Claude Sonnet 5.5 and Claude Haiku 5.5 it works only with `thinking: {"type": "adaptive"}`; otherwise remove the blocks yourself.